Every Sunday, a meal-planning service continues its subscribers' recipe conversations in bulk on `claude-sonnet-5-6`. Last month the team rewrote the system prompt. A live Messages request for one of those conversations now fails with a 400 error saying a thinking block is bound to a different conversation, yet the bulk run shows no such failure.

The difference comes from the Message Batches API. The prefix check tests whether the content before a thinking block changed after Claude produced it. A batch item that leaves `thinking.block_binding.prefix_mismatch_behavior` unset never receives the 400 error from that check. The API drops the invalid thinking blocks instead, or, on some models, it can let them through.

A clean batch run therefore doesn't prove the history is intact. The lasting fix is append-only code, which adds new turns without altering what came earlier.